**Code review: a Python worker that wraps an MCP server without a timeout**

The pull request under review adds a wrapped MCP server to a self-hosted worker for Claude Managed Agents, which is in beta. The worker uses the Python SDK. It connects to the MCP server through an MCP client and passes the agent's tool calls along to it.

**Reviewer:** The MCP client has no timeout. What happens if the server accepts a call and never answers?

**Author:** I assumed the agent would get an error fairly quickly. Our earlier TypeScript prototype had no timeout set either, and a hung call came back as an error after roughly a minute.

**Reviewer:** That minute came from the MCP SDK's default request timeout, which is the backstop for a TypeScript worker. A backstop is the fallback limit that applies when the MCP client has no timeout, and until it fires, a hung call does not become an error tool result. Python's backstop is a different mechanism: the worker's tool call limit, which fires after 325 seconds.

**Author:** So with this change, one hung MCP call could go 325 seconds before the agent sees an error result.

**Reviewer:** Yes. Moving to the Go SDK would not shorten it, because a Go worker also relies on its tool call limit of 325 seconds. Of those three SDKs, TypeScript is the one whose fallback fires after about a minute.

**Author:** That is too long for a lookup tool that normally answers in a moment. I'll put a timeout on the MCP client so that we don't depend on the backstop.

**Reviewer:** Approved once that is in.